A systems administrator wants a list of the servers from which Claude fetched files through the company's integrations, and hoped to get full download links. The Compliance API gives him the server address only.

In the activity feed (`GET /v1/compliance/activities`), the `claude_file_imported` activity records Claude downloading a file, or part of one, from a connector (MCP server). Its `source_origin` field holds the scheme, host and port the file came from, such as "https://files.example.com", without path and query. A host that could contain a key or token is not shown literally: it appears as its match in the connector's host list, for example "*.example.com", or as "credential-redacted.invalid". If the organization has a customer-managed key, `source_origin` is null, so his list will have no addresses from this field.